**Where a named agent's canonical system prompt lives**

The Cowork plugin and the Managed Agent template for a named agent in anthropics/financial-services draw on one system prompt, so that prompt needs one canonical home. It is kept in `agents/<slug>.md`, with `<slug>` being the agent's short name. Beside it are `.claude-plugin/plugin.json` and a `skills/` folder, whose contents are not originals but bundled copies synced from `vertical-plugins/`. All three sit inside the agent's plugin folder, `plugins/agent-plugins/<slug>/`.